**Manual chat-loop compaction: suitable uses**

Manual chat-loop compaction means a Claude application tracks tokens itself and replaces its message history with a summary when a threshold is crossed. The Claude Cookbook (November 2025) lists four fits: extended brainstorming sessions, learning conversations that span dozens of exchanges, iterative refinement of drafts, designs or solutions, and chat applications with any multi-turn interface. The developer gets full control over when and how compaction happens, which matters where the Anthropic Python SDK's automatic tool-runner compaction isn't available.